**Q: Am I right that closed captions and live transcription are two different things in Zoom's Meeting SDK, even though they seem to overlap?**

That's correct. The Windows captions guide in the Zoom plugin, a partner-built Claude plugin in Anthropic's knowledge-work-plugins repository, describes them as two related caption features that the Zoom Meeting SDK provides through a single interface, `IClosedCaptionController`. With manual closed captions, a person produces the text: the host assigns someone to type the captions. Live transcription is automatic speech-to-text, and translation is an optional addition to it. The overlap is real as well, because the guide says both features support multi-language translation when it is enabled. So the difference lies in who or what creates the caption text, a human typist in one case and automatic speech-to-text in the other.